**Why a deployment's system message holds only text**

System content appended to a new session by a deployment's initial events can be text and nothing else. The schema reflects that limit: each block offers a single attribute, `text`, wrapping a `text` string with the actual words, and there is no `document` or `image` attribute as there is for user messages. This list of blocks is `initial_events.system_message.content`, a read-only part of the `anthropic_beta_deployment` data source in the `anthropics/anthropic` Terraform provider.

```text
initial_events
  system_message
    content      (Attributes List)
      text       (Attributes)
        text     (String)
```